**What actually sets off the encryption key and storage webhooks for a Claude organization? Is it any single error?**

The triggers are more specific than that. In organization webhooks, a Claude API beta, each of the two groups reports a problem and the recovery from it.

Encryption key events concern your customer-managed encryption keys. One fires when your key management service (KMS) keeps refusing a key, meaning continued refusal, and another fires when that key works again.

Customer-owned storage events concern your buckets and follow a check that Anthropic runs daily. You get an event when a bucket fails the check and another when it passes again.

An endpoint receives only the event types listed in its `enabled_events`, so include the ones you need from each group.